Security when handling proprietary data, compliance with industry regulations, and robustness against adversarial attacks like jailbreaks are the three qualities that organizations need from AI models once they adopt automated workflows and multi-step agentic systems, in Anthropic's view. The company held that the shift to such systems fundamentally alters what is asked of AI, and it made this argument in the foreword of The 2026 State of AI Agents Report.